After a veterinary-scheduling company moved from AWS to Google Cloud, its internal review tool stopped finding the files that Anthropic sends about flagged messages. The tool still asks for paths that start at `review-cases/`.

Those files belong to Enterprise Frontier Safeguards (beta) on Claude Platform, and they live in the Case bucket, which is whichever bucket you select under **Safety Case and Transcript storage**. It can be on Amazon S3 or Google Cloud Storage, but the layout differs. When a Google Cloud Storage bucket is set up with the Terraform file from the Claude Console, every path starts with a folder named after your Anthropic organization ID:

```text
Amazon S3:             review-cases/
Google Cloud Storage:  <organization ID>/review-cases/
```

The fix is a configurable path root that is empty on Amazon S3 and holds the organization ID on this Google Cloud Storage bucket.